Directory sync, also called SCIM provisioning, is an optional feature of Claude for Government. It brings users and groups from the agency's identity provider into the tenant, which is the agency's deployment and holds its organizations. Once the groups have arrived, administrators do two things with them: they route the groups to organizations, and then they map the groups to seat tiers and roles. A seat tier decides which models a member can use and how much, and a role decides what the member can manage.